A data room holding hundreds of documents has to be searched for key commercial terms, financial metrics, risk factors and material issues. Claude can take on that work, accepting several documents in one request, building data extraction templates and arranging what it finds so that a reviewer can go through it. The constraint is the input limit, which large files or a high number of documents may exceed. This is the due diligence use case of Claude for Financial Services.